In C#, a tool that the SDK can run for Claude needs two things: a JSON schema describing its input, supplied through `Definition`, and code to execute on a call, supplied as a `Run` delegate. A weather tool's delegate might be:

```csharp
Run = (toolUse, _) =>
{
    var location = toolUse.Input["location"].GetString();
    return Task.FromResult<BetaToolResultBlockParamContent>(
        $"Weather in {location}: 20°C, sunny"
    );
},
```

The Anthropic C# SDK combines both in one object per tool for its beta tool runner, and that object's type is `BetaRunnableTool`.